**Organizing a conference. Any use for Claude projects?**

Event planning is a natural use for them. A Claude project is a workspace whose uploaded files are available in every chat inside it. For a conference, upload the venue contracts, speaker bios and attendee data to the project's knowledge base. Claude can then help you generate run-of-show documents, write communications to attendees, and produce post-event reports, all staying consistent with the event's theme. Because each conversation in the project draws on the same files, you can handle the schedule in one chat and the follow-up report in another without supplying the background again.